**Can someone show me a working curl command for signing out an org member? Not sure what JSON to send.**

You don't send any JSON. The Claude API's Sign Out User endpoint takes a POST with no body, and the member's ID goes in the path:

```bash
curl https://api.anthropic.com/v1/organizations/users/$USER_ID/sign_out \
    -X POST \
    -H 'Content-Length: 0' \
    -H 'anthropic-version: 2026-10-21' \
    -H 'anthropic-beta: admin-user-sign-out-2026-10-08' \
    -H "Authorization: Bearer $ANTHROPIC_API_KEY"
```

The `anthropic-version` header is optional. The `anthropic-beta` header is required, and leaving it out returns `400`. The endpoint is in beta for Claude Enterprise organizations, where the API key needs the `write:members` scope or the request gets `403`.